Members of a bike-share service chat with a support assistant, and its answers open with long caveats before reaching the point. The developer currently chops replies off at a fixed character count, which leaves broken sentences.

A short conciseness instruction effectively shortens the responses of Claude Opus 5. This one suits a user-facing multi-turn product:

```text
Keep responses focused, brief, and concise. Keep disclaimers and caveats short, and spend most of the response on the main answer. When asked to explain something, give a high-level summary unless an in-depth explanation is specifically requested.
```

The assistant's system prompt is long, with pricing rules and station policies. In a long system prompt, the instruction should be paired with a short reminder near the end:

```text
<tone_preference>
Keep outputs reasonably concise.
</tone_preference>
```